**Q: Admin setting for 1M context as the default in Claude Desktop?**

Use `modelPrefer1mContext`, a boolean managed configuration key labeled "Default to 1M context". It first shipped in Claude Desktop v1.28929.0, released on 2026-08-11.

The name depends on how you deploy. `modelPrefer1mContext` is the MDM key, meant for plist or registry deployment. In JSON, which is what a local configuration file or a bootstrap remote configuration uses, the setting sits inside the `models` object and is called `prefer1mContext`:

```json
{
  "models": {
    "prefer1mContext": "<boolean>"
  }
}
```